**Large schema works on `claude-opus-5-6`; is `claude-opus-5-5` a safe fallback?**

*The request goes through with both models configured, so I take it the Claude API validated the schema for each. Using server-side fallback (beta).*

Acceptance doesn't prove that. The API doesn't reject a request up front when your requested model accepts the schema but it can't be enforced on the fallback model. Schema limits are stricter on Claude 5.5 and earlier models, so a big schema may be over the fallback model's limits. A keyword that isn't part of JSON Schema is another example.

When the requested or a fallback model is later than Claude 5.5, as in your setup, the result can be a refusal with no further attempt. This applies with or without streaming, to structured outputs and strict tool use alike.